**Q: What's the intended way to find out which kind of block each item in a Claude beta response is, using the C# SDK?**

Use the `TryPick*` methods. On a `BetaMessage`, the reply type of `client.Beta.Messages.Create`, the `Content` property is an `IReadOnlyList<BetaContentBlock>`. Each `BetaContentBlock` is a discriminated union: one wrapper type that holds one of 18 possible block variants. Calling a `TryPick*` method such as `TryPickCompaction` or `TryPickToolUse` narrows the wrapper, and on a match the `out` variable gives you the concrete block type.

```csharp
foreach (BetaContentBlock block in resp.Content)
{
    if (block.TryPickToolUse(out BetaToolUseBlock? tu))
    {
        // work with tu.Input
    }
    else if (block.TryPickCompaction(out BetaCompactionBlock? compaction))
    {
        Console.WriteLine($"compacted: {compaction.Content is not null}");
    }
}
```

The example prints only a boolean for compaction because that block's content can hold secrets and shouldn't be shown or logged.